Pre-warming the Claude prompt cache with `max_tokens: 0` only helps if the entry ends at content that real requests share, such as the system prompt. Letting the system choose the location fails here, since automatic caching marks the final block and that is the placeholder user message. The developer has to put `cache_control` directly on the shared content block, which is known as an explicit cache breakpoint.